**Reference card: where Claude refusals and fallback are available**

**The feature in brief.** On Claude Platform, safety classifiers examine requests as well as responses. If one declines, the caller receives a refusal, a normal response that stops before any output or partway through, leaving no answer or an incomplete one. Fallback is the follow-up step of sending the same request to another model.

**Supported models**

| Family | Model IDs |
| --- | --- |
| Fable | `claude-fable-5-2`, `claude-fable-5-1`, `claude-fable-5` |
| Mythos | `claude-mythos-5-2`, `claude-mythos-5-1`, `claude-mythos-5` |
| Opus | `claude-opus-5-6`, `claude-opus-5-5`, `claude-opus-5` |
| Sonnet | `claude-sonnet-5-6`, `claude-sonnet-5-5` |
| Haiku | `claude-haiku-5-5` |

**Supported platforms.** Each of these is listed as stable for refusals and fallback:

- Claude API
- Amazon Bedrock
- Amazon Bedrock (bedrock-runtime)
- Claude Platform on AWS
- Claude Models on Google Cloud (Anthropic managed)
- Claude Models on Google Cloud (Google managed)
- Microsoft Foundry

**What is still in beta.** The stable listing does not remove the beta status of two ways to retry. Server-side fallback is in beta; it suits developers who want the API to retry inside one request, and it accepts only permitted models. Client-side fallback is in beta too; it suits SDK users who want a single setting on the client, with each retry sent as another request.

**Reading the card.** A team that calls `claude-sonnet-5-6` through Microsoft Foundry finds its model in the table and its platform in the list, so its app needs to detect refusals and decide how to retry them.